An intern is asked to make a music-lesson planner's custom eval output show up in the team's report viewer. The output holds Claude's raw content blocks, `usage` data and two in-house quality scores, and she needs to know what her glue code must do.

For the full viewer of the `/claude-api hillclimb` workflow, `build-report.mjs`, that glue is called an adapter, and it has three jobs:

1. Assemble `Turn[]`, the conversation turns, from the raw content blocks.
2. Compute `RepResult.perf`, the performance figures, from `usage`.
3. Declare the metrics, here the two quality scores.

The adapter follows `shared/evals/report/SCHEMA.md` in the claude-api skill, typically runs to a few dozen lines, and goes straight to `render()`. It is needed only when the run directory differs from the standard layout, and it applies to the full viewer, not the lite builder.